The Pipedrive connector for Claude lists seven tools for creating and changing records in the Pipedrive CRM (customer relationship management system). Five of them add something new: `addActivity`, `addDeal`, `addNote`, `addOrganization` and `addPerson`. The remaining two are `convertLeadToDeal`, which turns a lead into a deal, and `updateActivity`, which changes an activity.